**For a small admin task in Ruby, I want to dump every revision of a Claude Managed Agents agent and then shelve it. What are the calls, and do I get timestamps?**

Both calls take the agent ID, and both give you a timestamp that responds to `.iso8601`.

```ruby
client.beta.agents.versions.list(agent.id).auto_paging_each do |version|
  puts "Version #{version.version}: #{version.updated_at.iso8601}"
end

archived = client.beta.agents.archive(agent.id)
puts "Archived at: #{archived.archived_at.iso8601}"
```

Calling `auto_paging_each` on the result of `versions.list` walks through every version of the agent. Each item exposes its number as `version.version` and its time as `version.updated_at`. Shelving is called archiving: `archive` archives the agent, and the object it returns carries `archived_at`.